**Q: Our worker crashed partway through a Claude Managed Agents session. On restart it reads the whole event history, which includes every tool call the agent ever made. Which ones should it execute?**

Only the ones nobody has taken care of. As you go through the history from `events.list()` (`client.beta.sessions.events.list(session.id)` in the TypeScript SDK), rule out two groups:

- calls that already have a result in the history
- calls that your own record shows you started

Don't start either kind again. Answer all the remaining calls.

The second group depends on your client keeping its own record of the calls it has started, since a call that is underway may have no result in the history yet. Sessions that use async tools have separate reconnection guidance, so check it if that applies to you.